**Name-matching drill: which install line gives which client?**

Claude Models on Google Cloud (Anthropic managed) is the Claude API run by Anthropic and accessed from a Google Cloud project. Its SDK client, which is in beta, has a different package and often a different name in each language. Answer each prompt before reading the line under it.

*You see `AnthropicGoogleCloudClient` in a file. What is the language, and what was installed?*
It is C#, and the command was `dotnet add package Anthropic.GoogleCloud`.

*You see `Anthropic::GoogleCloudClient`, with two colons.*
This is Ruby. `gem install anthropic googleauth` brings in the SDK and the `googleauth` gem.

*You see `Anthropic\GoogleCloud\Client`, with backslashes.*
PHP is the language, and the setup was `composer require anthropic-ai/sdk google/auth`.

*A TypeScript service needs `AnthropicGoogleCloud`.*
Run `npm install @anthropic-ai/google-cloud-sdk`. Like C#, TypeScript gets the client from a dedicated package.

*You see a call to `googlecloud.NewClient()`.*
The code is Go, and the package came from `go get github.com/anthropics/anthropic-sdk-go/v2/googlecloud`.

*You see `GoogleCloudBackend`. How many dependencies should the build file list?*
A Java build lists two. In Gradle they read:

```kotlin
implementation("com.anthropic:anthropic-java:3.27.0")
implementation("com.anthropic:anthropic-java-google-cloud:3.27.0")
```

A Maven build expresses the same pair as artifactIds `anthropic-java` and `anthropic-java-google-cloud`, both under groupId `com.anthropic` at version `3.27.0`.

The C# and Ruby names are the easiest to confuse, since they differ only by the `::` after `Anthropic`.